A recruiter filling several roles at once is buried in applications, calendar juggling, and interviewers who never send their notes. He wants to know how AI agents might divide up hiring while people stay involved. monday.com's HR use case, "From job post to hire," assigns four agents to the process. A Resume Screener scores applications, surfaces top candidates, and sends rejections. An Interview Scheduler handles all scheduling and confirmations. A Hiring Coordinator keeps all stakeholders updated throughout the process, so that there is always a human in the loop. A Feedback Manager collects structured interviewer feedback automatically. monday mapped these jobs for its agent-first platform, as reported on claude.com in August 2026.